**GitLab's outlook on working with Anthropic**

GitLab, at the time of Anthropic's Claude Enterprise case study, was eager to integrate Claude further into its products through the Anthropic API and to drive adoption of Claude internally. GitLab's Taylor McCaslin said: "Anthropic is a leader on the model development front, particularly at the speed of releasing models. The models are constantly getting better, faster, and cheaper."